**Q: I just want to try the Claude apps gateway on my laptop. Do I really need to provision a proper database first?**

The gateway does need PostgreSQL, since the `store` block in `gateway.yaml` is required and the database holds device grants and rate-limit counters. For local development, though, a throwaway Postgres container is enough. Start one like this:

```bash
docker run --rm -p 127.0.0.1:5432:5432 -e POSTGRES_HOST_AUTH_METHOD=trust postgres
```

Then point `store.postgres_url` at that container with a `postgres://` or `postgresql://` URL. You don't need to create tables yourself, because the gateway runs its own schema migrations at boot. Treat this container as a local development setup only, not as the database for a deployed gateway.